**Checking whether Access Transparency is on (Claude API, beta Compliance Settings)**

Whether Access Transparency is on or off is expressed in the Claude API's beta Compliance Settings by a single `type` value. A value of `"enabled"` means that it is on, and `"disabled"` means that it is off. This status can be read but not written, because the object that carries it is read-only. That object is named `BetaAccessTransparency`, and its off state is shown below.

```json
{"type": "disabled"}
```